**`--reuse-values` and Claude Enterprise MCP tunnel upgrades**

The Helm flag `--reuse-values` is the wrong choice when upgrading a Claude Enterprise MCP tunnel, because with it Helm can keep a route that you deleted. Pass the complete `values.yaml` file with `-f` instead, along with the recorded chart version and digest. For the default install name `mcp-tunnel`, the upgrade looks like this:

```bash
helm upgrade mcp-tunnel \
  oci://us-docker.pkg.dev/anthropic-public-registry/charts/tunnel:<chart-version>@<chart-digest> \
  -n mcp-tunnel \
  -f values.yaml
```